**My recurring job needs files and tools that only exist on my laptop. Which Claude Code scheduling option fits? And what if I just want to check on something repeatedly while I'm in the terminal?**

Pick a Desktop scheduled task for the recurring job. Desktop scheduled tasks run on your own machine and have direct access to your local files and tools. Cloud scheduled tasks are different: they run in the cloud, which is why they continue when your computer is off.

For the repeated check, use the `/loop` command. It repeats a prompt within a Claude Code CLI session, which suits quick polling.